**Q: My shell exports `AWS_REGION` and working credentials, so any `ProxyCommand` should inherit them. Why does Claude Desktop's SSH connection give me `You must specify a region`?**

Inheritance isn't guaranteed here. On macOS and Linux, check whether your shell exports any of these three variables:

* `AWS_SESSION_TOKEN`
* `AWS_SECURITY_TOKEN`
* `AWS_CREDENTIAL_EXPIRATION`

If it exports one, the `ProxyCommand` that Claude Desktop runs doesn't get the shell's AWS credentials, `AWS_REGION`, or `AWS_PROFILE`. The AWS CLI then reports `You must specify a region` or `Unable to locate credentials`, even when the same command works in your terminal.

To resolve it, pass `--profile` to the `aws` command in the `ProxyCommand`, naming a profile in `~/.aws/config` that sets a region and gets credentials without input from you.